**Walk me through SAML sign-in to a signed Claude request on Bedrock**

*We have a SAML identity provider. What happens between a developer logging in and a request reaching Claude in Amazon Bedrock?*

This is the IAM assumed roles path. First, an administrator creates an IAM role scoped to your Claude models. Its trust policy names the identity provider, which can be SAML, OIDC or AWS Identity Center. Its permissions policy grants `bedrock-mantle:CreateInference` only on the allowed model ARNs.

The developer then authenticates through the corporate identity provider and assumes that role. AWS STS issues temporary credentials, and the developer uses them to sign requests to the `bedrock-mantle` endpoint. The session has a maximum length of 12 hours.